Ahead of a quarterly review, a product manager at a travel booking company has to answer a plain question from her director: are more people using our Claude integration than before, and is it climbing or slipping among the others listed?

The observability dashboard for Claude connectors, which Anthropic released in public beta on June 8, 2026, tracks adoption for connectors published in Claude's directory. Connectors are built on the Model Context Protocol (MCP). Connector owners can monitor three adoption figures over time: active users, total tool calls and directory rank. Active users tells her how many people use the connector, total tool calls shows how much it is used, and directory rank shows its position in the directory. Since all three are shown over time, she can report a trend. She needs Admin or Owner access on a Team or Enterprise plan.